Part of the teaching material in AI Executive Edge, the C-suite GenAI masterclass that Quantium's leadership team runs in person for other executives, comes from a chief executive's own projects: a digital twin of himself and a digital advisory board. Justin Spratt of Quantium told Anthropic that significant time went into building both. The person who built them was Quantium's own CEO, Adam Driussi.